Three requests come from the same developer at a car-wash chain in one afternoon of Claude Code work: fix a date-parsing bug in the booking form, tune a regression that predicts busy hours, and find out why the review-reply feature's call to the Claude API fails.

Only the third request activates the `claude-api` skill, the bundled Agent Skill that gives Claude current reference material for the Messages API and Claude Managed Agents (beta). Automatic activation happens when a developer asks Claude to help build, debug, or optimize something with the Claude API, an Anthropic SDK, or Managed Agents. Debugging the review-reply call falls in that group, so asking in plain words is enough.

The date bug is a general programming task and the regression is ML or data-science work. The skill stays inactive for both kinds.